The trade-show demo is over, and the developer of a karaoke app wants to tidy up. Over three days she uploaded sample lyric sheets and ran a timing agent on them dozens of times. Her teardown list has a single line: "remove the agent runs."

That list needs a second line. In Claude Managed Agents, which is in beta, each run is a session whose conversation history, sandbox state, and outputs are stored server-side, and its transcript persists until deleted. Sessions are deleted through the API. Files that she uploaded are deleted separately, also through the API.

Her teardown therefore becomes two steps: delete the demo sessions, and delete the uploaded lyric sheets. Neither has to wait for a particular moment, since both deletions are available at any time, during the show or weeks after it.